The vidIQ connector for Claude, listed in the Claude marketplace, includes a group of channel-related tools. Its description mentions researching YouTube channels and analyzing connected channels with YouTube Analytics. Nine of the listed tools relate to channels:

```
vidiq_channel_stats
vidiq_channel_search
vidiq_get_channels_by_ids
vidiq_user_channels
vidiq_channel_videos
vidiq_channel_performance_trends
vidiq_channel_analytics
vidiq_subscriber_insights
vidiq_similar_channels
```

Each of these names starts with the `vidiq_` prefix.